Mercury, the company whose accounts the Mercury plugin connects to Claude, is "a fintech company, not an FDIC-insured bank," according to the plugin's listing in the Claude marketplace. The same disclosure names the institutions that supply the banking services: Choice Financial Group and Column N.A., both identified as Members FDIC. The statement appears as a footnote under the plugin's description.